**Worked example: equal accuracy, different behavior**

Suppose a Claude API app labels support tickets as urgent (positive) or routine (negative). Its eval set holds 20 urgent and 80 routine tickets, each labeled. The figures below are hypothetical and compare two prompt variants.

| | Variant A | Variant B |
|---|---|---|
| Urgent tickets flagged (true positives) | 18 | 12 |
| Urgent tickets missed (false negatives) | 2 | 8 |
| Routine tickets flagged (false positives) | 10 | 2 |
| Routine tickets passed (true negatives) | 70 | 78 |

This table of counts is the confusion matrix, the natural basis for metrics in a classification task. A lone pass-rate gives A 88% and B 90%, which suggests B is better. With labeled positives and negatives available, though, grading should not be reduced to that one figure. The eval should list these metrics separately next to accuracy:

| Metric | Variant A | Variant B |
|---|---|---|
| Accuracy | 88% | 90% |
| Precision on positives | 64.3% (18/28) | 85.7% (12/14) |
| Recall on positives | 90% (18/20) | 60% (12/20) |
| Specificity on negatives | 87.5% (70/80) | 97.5% (78/80) |
| False-positive rate | 12.5% (10/80) | 2.5% (2/80) |

B gained two points of accuracy by giving up recall for precision. It raises fewer false alarms and misses four times as many urgent tickets. Accuracy alone conceals that exchange. When each metric has its own column in the eval report, the developer can see it and decide whether missed urgent tickets or false alarms matter more for the product.